A project pinned to an `anthropic-java` release older than 3.3.0 cannot loop directly over a Claude Managed Agents session stream. Direct iteration of the beta stream from `client.beta().sessions().events().streamStreaming(session.id())` needs Anthropic Java SDK 3.3.0 or later. A dependency such as 3.24.0 meets that requirement, so code built against it can use `for (var event : stream)`.

```xml
<dependency>
    <groupId>com.anthropic</groupId>
    <artifactId>anthropic-java</artifactId>
    <version>3.24.0</version>
</dependency>
```

```java
try (var stream = client.beta().sessions().events().streamStreaming(session.id())) {
    for (var event : stream) {
        // handle each event
    }
}
```